# MCP servers in Claude Code 2.1.352

MCP servers give Claude Code additional tools, and they can also send events that a session subscribes to. Release 2.1.352 touched four parts of how Claude Code works with them: permissions, logging, sign-in and subscriptions.

The permission change lets a settings file hold a deny or ask rule on one parameter of an MCP tool. The changelog gives this example:

```
mcp__github__create_pull_request(repo:acme*)
```

The text before the parentheses names the tool, and the text inside names the parameter, `repo`, with the pattern `acme*`. The support was added for deny rules and ask rules.

For logging, the release introduced `OTEL_LOG_TOOL_NAMES`. It records MCP names, along with skill and plugin names, in OpenTelemetry's tool, `skill_activated` and `plugin_loaded` events. Tool inputs are not included.

Sign-in lost an experimental option. The sign-in enabled by `CLAUDE_CODE_ENABLE_XAA` was removed, together with the `claude mcp xaa` command, the `--xaa` flag, `oauth.xaa` and `xaaIdp`. Servers that used it now go through normal OAuth sign-in in `/mcp`.

Subscriptions to events from MCP servers arrived earlier, in version 2.1.349, as an opt-in beta on Pro, Max and Ultra. Version 2.1.352 changed them so that they no longer end after 30 minutes in Remote Control, VS Code and Claude Desktop sessions.